**Q: In the Claude for Financial Advisors plugin, when `/pre-meeting` sends a helper to read one of my systems and it isn't hooked up, who tells me I can supply the data another way?**

Claude does, as the main agent talking with you. The pre-meeting skill, which builds a client review prep document, has Claude dispatch one `source-extract` subagent per data source. When one of these subagents returns `NOT CONNECTED`, the skill treats it as a case of its Connector Placeholder Convention. The subagent will not offer the manual fallback itself, because it is not in the conversation with the advisor and only hands its result back. The skill therefore assigns the offer of the manual fallback to Claude.